**Q: My app takes both photos and PDFs from users and forwards them to Claude. One set of validation rules for both?**

Plan on checking two pages, because Claude's image and PDF support are documented separately. Images must fit the supported formats and size limits. Those are on the Vision page, `https://platform.claude.com/docs/en/build-with-claude/vision.md`, together with resolution, token cost and code examples. PDF handling capabilities, limits and examples have their own page, `https://platform.claude.com/docs/en/build-with-claude/pdf-support.md`. Write your photo validation from the Vision formats and size limits, and your PDF validation from the PDF limits. The Vision material on resolution and token cost is also what you need when estimating how many tokens the photos will use.